A slide for next week's review at a calendar-app company claims that starting cheap and escalating on failure "makes our Claude coding agent more accurate." The engineer presenting it should change the headline to cost.

The policy runs each task at low effort, the parameter governing how much Claude thinks and checks its work, and re-runs failures at higher effort. With Claude Opus 5.5 on a SWE-bench Pro subset, `low` with failures re-run at `high` solved about 97% of tasks against 95.3% with everything at `high`. Most of that small lift comes from having a second attempt. Re-running the failures of one `high` run at `high` scored about the same, for more money.

The case for adopting the policy is the saving: about $0.17 USD per task against $0.29 USD with everything at `high`.